Mei-Ling maintains data jobs for a language school whose engineers sign in with `gcloud`. She wants to register an agent job using those Google credentials and is unsure which address to call.

On Google Cloud (Anthropic managed), the Create Deployment endpoint of Claude Managed Agents (beta) lives under `claude.googleapis.com`. Her project and workspace ID both go in the URL path, the location is `global`, and the path ends in `/invoke/v1/deployments`:

```bash
curl https://claude.googleapis.com/v1/projects/$ANTHROPIC_GOOGLE_CLOUD_PROJECT/locations/global/workspaces/$ANTHROPIC_GOOGLE_CLOUD_WORKSPACE_ID/invoke/v1/deployments \
    -H 'Content-Type: application/json' \
    -H 'anthropic-version: 2026-10-21' \
    -H 'anthropic-beta: managed-agents-2026-04-01' \
    -H "Authorization: Bearer $(gcloud auth application-default print-access-token)" \
    -d '{
          "agent": {"id": "agent_011CZkYpogX7uDKUyvBTophP", "type": "agent"},
          "environment_id": "env_011CZkZ9X2dpNyB7HsEFoRfW",
          "initial_events": [{"type": "user.message",
            "content": [{"type": "text", "text": "Summarize new enrollments."}]}],
          "name": "Enrollment summary"
        }'
```

The bearer token is the output of `gcloud auth application-default print-access-token`, which the shell inserts when the command runs. She sets the two environment variables first and swaps in her own agent and environment IDs.